**Worked example: enrolling 23 named contacts with the Common Room contact-actions skill**

A seller asks Claude, working with the Common Room plugin, to enroll 23 named contacts in an Outreach sequence that uses RoomieAI prompts, so RoomieAI writes the messages.

*Review.* The contact-actions skill has Claude offer to review the messages first. It calls commonroom_get_message_drafts for 10 contacts per call until all are covered, which here takes three calls of 10, 10 and 3. The seller rewrites four messages, and Claude applies those edits.

*Approval.* Claude asks once, naming the 23 contacts, the action, the sequence, the sender and the four edits. The skill's sample wording, written for a larger run, reads:

> "Enroll 214 contacts in **Pricing Intent — Q4** (Outreach), sending from jane@acme.com. This sends real emails on the sequence's schedule. Go ahead?"

The request must state what can't be undone. For this sequence, real outreach goes out now and on its schedule, the four edited messages stay on those contacts for later enrollments, and RoomieAI writes any message lacking a saved edit at send time. Another destination would need another warning: a HubSpot workflow runs its own automation and can send emails by itself, a Salesloft AI email task queues an email for the rep to review and send, and a CRM export overwrites fields on existing records.

*Run.* Once the seller approves, Claude calls commonroom_enroll_in_sequence (the skill's other run tool is commonroom_push_contacts) and reports the runId plus any contacts rejected up front. If a follow-on action seems useful, Claude asks first, because the skill bars chaining a second run without asking.